**I picked 7 days when I created my Claude API key, and now I need it for longer. How do I extend it?**

You can't. A Developer API key's expiration is set when you create it on the API keys page of the Claude Console (`platform.claude.com/keys/api-keys`), and it is fixed from then on. Create a new key with the lifetime you need.

The options at creation are a preset of 3 hours, 1 day, 7 days, or 30 days; a custom date and time; or **Never**. That last option is intended for keys that you store in a secrets manager and rotate yourself. An organization's maximum expiration policy, if one exists, narrows these choices.